A company's user profile on Claude Platform covers everyone at that company. Since a user profile stands for one end customer, and the company is the end customer, it gets a single profile however many people work there. Send that profile's `uprof_` ID on every Claude API request you make for anyone at the company. Your own usage sits outside this scheme and needs no user profile.